**Picking up yesterday's conversation without the wait**

Every morning Oliver, a technical writer, reopens the long Claude Code conversation he left the night before. His project runs setup scripts at session start, and he used to wait for them to finish before his history appeared.

Claude Code 2.1.268 (September 10, 2026) improved both ways of reopening a conversation:

```bash
claude --continue
claude --resume
```

With either flag, the conversation began appearing immediately instead of waiting for SessionStart hooks, which are the hooks that run when a session starts. The first message Oliver sends also no longer re-reads the whole transcript.

He can keep his SessionStart hooks rather than removing them to get the history on screen sooner. Running `claude --version` shows whether his installation includes the improvement.